Before her team adopts an AI workflow, a research director wants to know what the valuation step will hand back. In the initiating-coverage skill of Anthropic's financial-services repository, that step is Task 3, and its output is a 4-6 page valuation analysis plus Excel tabs. It covers a discounted cash flow (DCF) analysis with sensitivity tables, 5-10 comparable companies with a statistical summary, and precedent transactions if applicable. It also includes a valuation football field, which shows valuation ranges, along with a price target, a BUY/HOLD/SELL recommendation, the percentage upside and 3-5 key catalysts. The repository's README says its agents draft analyst work product for review by a qualified professional, do not make investment recommendations, and stage every output for human sign-off.